**Deciding the column count of a Notion table**

The number of columns in a Notion table has to be settled at creation, since the Notion API does not allow the width to be changed afterward. Every row must match it: a row's payload, `{cells: [[rich_text...], ...]}`, holds one inner array for each column, so a table of width 3 needs three inner arrays per row. The field that fixes this is `table_width`, found with `has_column_header` and `has_row_header` in the `table` block, whose children are `table_row` blocks. Anthropic's notion-api skill in claude-tag-plugins documents the rule.